New reps at a solar-panel distributor practice on a training site that needs a realistic quarterly sales tracker. So far the developer has asked Claude for comma-separated rows and assembled the workbook by hand.

The Excel Agent Skill, a pre-built Skill that creates and analyzes spreadsheets, lets Claude produce the file itself. In a Claude Messages API request, set `skill_id` to `"xlsx"` under `container.skills` and enable the code execution tool, which Skills require. With the Python SDK:

```python
response = client.messages.create(
    model="claude-opus-5-6",
    max_tokens=16000,
    container={
        "skills": [{"type": "anthropic", "skill_id": "xlsx", "version": "latest"}]
    },
    messages=[
        {
            "role": "user",
            "content": "Create a quarterly sales tracking spreadsheet with sample data",
        }
    ],
    tools=[{"type": "code_execution_20260521", "name": "code_execution"}],
)
```

The model has to support the code execution tool. The response carries a file ID for the spreadsheet, which the site downloads with the Files API.